# Troubleshooting a Claude Tag weekly digest routine

A routine is scheduled work that Claude Tag repeats in a team's channel, such as a weekly status digest. The entries below cover problems with its timing and scope.

**The digest arrives at an unexpected hour.**
Check the time zone. The day, the time zone and the digest's sections are all set in the message that created the routine. Ask Claude to list the routines in the channel. The list shows the day and time Claude scheduled for each routine, and those times tell you whether the time zone is right. If it is wrong, one fix is to stop the routine and send a new setup message that states the correct zone.

**The digest is still posting after the project ended.**
This is expected. A weekly digest routine stays on its schedule, for example every Friday, until someone in the channel changes or pauses it. To end the posts, name the routine in a message and ask Claude to stop it. Anyone in the channel can do so, including people who did not set it up.

**The routine was stopped and the team wants it back.**
One message sets it up again.

**The digest covers the wrong material.**
Describe the change you want in a message. Any channel member can alter what a routine covers this way.

**A change was requested, but the latest post looks the same.**
Claude applies a change to a routine's coverage from the next run, so look for it in the following digest.